**Configuration review: an internal MCP server behind a Claude Enterprise MCP tunnel**

*The proposal.* A team wants to expose an inventory MCP server through an MCP tunnel, which carries Claude's requests from Anthropic to a proxy in the company network and then along a route to the server. The server has no sign-in. Its health and metrics endpoints share the routed port. The author's reasoning is that only Anthropic can use the tunnel and that only the warehouse team knows about the server.

*Comment 1: the missing sign-in blocks approval.* The proxy does not authenticate its caller. Any process able to reach it, including one inside our own network, can reach the MCP servers behind it. Outside the network, a system between Anthropic and the proxy can send the proxy its own requests even though tunnel access is restricted, because the TLS session does not establish that Anthropic sent a request. The server must authenticate callers. Please require OAuth as described in the MCP authorization specification, and find out whether OAuth sign-in must be set up through the tunnel as well.

*Comment 2: the team limit is not enforced.* Claude can call this route for any member, and the tunnel does not authenticate to the server. A warehouse-only rule has to be an access restriction on the inventory server.

*Comment 3: health and metrics are exposed.* All paths on the route's internal host and port are reachable through it. Require authentication on these two, or put them on a port without a route. OAuth metadata, token and registration endpoints are the exception and may stay open on the routed port.